**Q: Our team runs some Claude Code cloud sessions on our own runners and others on Anthropic's environments. I've been using `--cloud` to message the self-hosted ones. Is there a different command for the Anthropic-hosted ones?**

There's no second command to learn. The follow-up command works the same whether Anthropic hosts the session or it runs on a self-hosted environment, the option (in public beta on Team and Enterprise plans) that executes sessions on infrastructure your organization operates:

```bash
claude -p "your message" --cloud <session-id>
```

For either kind of session, run it from a machine where you're logged in with `claude auth login`, and identify the session by its bare `session_...` or `cse_...` ID or its claude.ai/code URL. It posts one message per run.